**Q:** I assumed that turning on Bash sandboxing in Claude Code walls off my home folder. Does it?

**A:** It doesn't by default. Bash sandboxing is the Claude Code feature in which your operating system limits where Claude's shell commands can write files and which hosts they can reach, and sandboxed commands can still read files in your home folder. To limit those reads, set `permissions.blockReadsOutsideWorkingDirectories` to `true` in a settings file. The key requires Claude Code v2.1.257 or later.

With the key on, sandboxed commands are limited in what they can read in your home folder and in common mount points such as `/mnt`. They keep read access to your working directories and to some files that Git and Claude Code need. In some cases the block skips sandboxed commands.